**The third tool call in the SEP-2322 rolling-upgrade workflow**

The rolling-upgrade workflow of Model Context Protocol proposal SEP-2322 (created 2026-02-03, Final) ends with a third tool call from the client. That call contains the response to the new "microsoft_login" input request and echoes the `requestState` string that the upgraded server sent in its incomplete response. The server reads the earlier "github_login" answer from the request state and "microsoft_login" from the input responses, which gives it everything needed to perform the call and return a complete response. The "google_login" response, sent earlier for the old server version, is no longer needed and doesn't matter.